"Always allow for connector tools" and Automatically approve mode are two Claude Enterprise items in Organization settings that match two different approval complaints in unified Claude, the merged chat and Cowork experience. The first is checked, together with connector policies, when a connector is blocked or asks for approval every time; the question is whether it is on. For the second, the helpdesk checks whether the mode is allowed when Claude keeps asking a user to approve actions.